**As an admin rolling out new laptops: is label blocking guaranteed to be active from the first moment someone opens the Claude add-in?**

No. On Enterprise plans, the Claude add-ins for Excel, PowerPoint, Word, and Outlook load the organization's list of blocked Microsoft Purview sensitivity labels for members signed in with an account in that Claude organization. If an add-in cannot load the list, for example the first time it is opened on a device, Claude may read and work with content that has a blocked label until the list loads. In Excel, PowerPoint, and Word, a device that already knows your organization blocks labels behaves differently: it shows "Can't check your organization's policy" when the list fails to load.